**Why the shell sandbox is locked on in Code**

A shell sandbox that stays locked on in Code, in Claude Desktop on 3P (third-party deployments), can trace back to the egress host list. The lock applies for every list except `*`. It applies with no list too, apart from one case: the app is set up by a local file alone and `blockReadsOutsideWorkingDirectories` is off. Without `parentSettingsBehavior: merge`, Claude Code managed settings usually take precedence over the lock. The key responsible is `allowedEgressHosts`.